**Bringing tools, company knowledge, and the web to Claude**

Everyday work draws on the tools a person uses, the knowledge a company holds, and information on the web. Claude connects to these through three features: Connectors, Enterprise Search, and Research. Plan matters when choosing among them. A Pro, Max, or Ultra subscriber can use Research but not Enterprise Search, which is limited to Team and Enterprise. Team and Enterprise plans qualify for both, while the Free plan includes neither.